**`BetaScreenshotResult` and `BetaComputerCursorPositionResult`**

`BetaScreenshotResult` is the return type of the `screenshot` and `zoom` tools in an Anthropic TypeScript SDK computer toolset driver, which is a subclass of the beta class `BetaAbstractComputerToolset20260801`. `BetaComputerCursorPositionResult` is what `cursor_position` returns. All the remaining tools, such as `left_click` or `scroll`, return either nothing or one line of text for the model.

```ts
protected override async screenshot() {
  return { data: await this.backend.pngBase64() };
}
```